**I've got several test projects in Claude to get rid of. Can I delete them from the list without opening each one?**

Yes, a project can be deleted directly from the Projects page at claude.ai/projects. Repeat these steps for each test project:

1. Locate the project on the page.
2. Click the three dots ("..." button) on the upper right corner of the project.
3. Select "Delete" from the menu that appears.
4. Click "Yes, delete" in the confirmation pop-up.

If any of those test projects are archived, unarchive them first. Claude doesn't show the delete option for an archived project.